**When someone can't save a file from a shared page**

Start by asking how the person reached the page you published from Claude Code. If they are outside your organization and have only a public link, the download control isn't usable for them. If they belong to your Team or Enterprise organization, saving files works on most shared artifacts (Claude Code's web pages on claude.ai) without any role above **Viewer**. For a colleague on that role who still can't save, open the share dialog and try a higher role; **Commenter** is one option.